**Could a symlink inside an allowed folder let Claude Code read my SSH key? I allow `Read(./project/**)` and deny `Read(~/.ssh/**)`.**

No, that read is blocked. Claude Code tests both the path Claude requested and the file it resolves to, and the two rule types have different thresholds:

- An allow rule counts only if both paths match it. Reading through a link that sits in an allowed directory but points outside it doesn't satisfy the rule.
- A deny rule counts if either path matches, which makes a link to a denied file denied as well.

Suppose `./project/key` is a symlink to `~/.ssh/id_rsa`. The target lies outside `./project`, so your allow rule fails, and the target matches `Read(~/.ssh/**)`, so the deny rule blocks it.